**How hooks tell parallel Researchers apart**

Researcher subagents run in parallel in the Claude Agent SDK's Python demo named the Multi-Agent Research System (`research-agent` in `anthropics/claude-agent-sdk-demos`), and the hooks that intercept tool calls have to work out which subagent issued each one. They rely on the ID produced when the Lead Agent spawns a Researcher via the `Task` tool, for instance "task_123". That value appears on all of that Researcher's tool calls, in the field called `parent_tool_use_id`, as in `parent_tool_use_id = "task_123"`.